New objects under `slab/` or `safeguards-data/slab/` are the failure signal to monitor on a customer-owned Amazon S3 bucket in Enterprise Frontier Safeguards (EFS, in beta). Watch for them while you send requests. Don't wait for an email about a failure, and don't depend on the bucket's status by itself. One case needs a different reading: if you selected the storage destination for a workspace in the last few hours and nothing has arrived, the change might not have taken effect.